`add_tools()` and `remove_tools()` calls made while handling a message in the Anthropic Python SDK tool runner (`inline-tools-2026-09-15` beta) are sent together as one `role: "system"` message. It lists the changes in the order you made them and comes right after that turn's tool results. Changes made before iterating follow the initial messages. After a paused turn (`pause_turn`), the turn is sent back as it came and the changes go out with the request after that. Changes still waiting when the run ends are never sent.